# Claude for Legal Teams: Artifacts, Plugins and Where Claude Works

Anthropic's "Claude for legal teams" offering is organized around legal artifacts. An artifact, in this sense, is a ready-made template that a team can edit to make its own. The legal artifacts are built for legal work such as scanning regulatory change, reviewing contracts and tracking renewals. A team can ask Claude to tailor an artifact, and it can add its own data and plugins.

A legal plugin is a different kind of building block. It combines tools, skills and integrations to tune Claude to an industry. Alongside artifacts and plugins, a team can drop in its playbooks and guidelines so that Claude knows the organization and its preferences on day one. According to Anthropic, the offering was designed with input from three groups: in-house teams, law firms and legal tech partners.

Two features determine where the work takes place. First, Claude operates inside Word and Outlook, the programs in which legal teams already draft and negotiate. There it can review counterparty paper against the team's playbook with tracked changes, and the lawyer never has to leave the document. Second, Claude connects to tools that legal teams already use, among them iManage, NetDocuments, Ironclad and Bloomberg Law, which reduces re-explaining, copy-pasting and tab-switching.

Anthropic also addresses privileged work. On Team and Enterprise plans, it says, it doesn't train on customer content by default. Enterprise admins set how long that content is retained. The company adds that a lawyer stays in charge of the work and the judgment.